`client.messages.parse()` in the Claude TypeScript SDK, along with the equivalent parse helper in the Python SDK, gets its structured result from the first `text` block of the response. That position is unreliable once a request with JSON outputs (`output_config.format`) also enables server tools. A model such as `claude-opus-5-6` can place JSON or ordinary text around a tool call, a web search for instance, in a block that comes before the answer. The helper may then read that earlier content. With server tools present, use `client.messages.create()` and take the last `text` block.